A host application on the Claude Agent SDK for TypeScript can receive periodic, AI-generated summaries of how a running subagent is progressing. They cover foreground and background subagents alike, and each one arrives in the `summary` field of a `task_progress` event. The summaries are enabled by an option introduced in version 0.2.72, whose name is `agentProgressSummaries`.